A content designer reviewing a feature plan dislikes the wording of an error message and would rather rewrite it in place than describe the fix in a comment. The html-plan plugin (anthropics/claude-plugins-community) supports this with `doc-draft`, a block for long text that the reader should edit. The plan's author gives it an `id` and a `label`, and puts the text in a `<script type="text/plain">` element as the first child:

```html
<doc-draft id="copy" label="The failure notice">
<script type="text/plain">
We tried 3 times. It is in Scheduled.
</script>
</doc-draft>
```

When the designer edits the notice, the edit comes back as a diff, showing what changed against the original text. The html-plan blocks reference groups `doc-draft` with the blocks to use only when none of the main blocks fits.